No Anthropic reviewer looks at safety findings for a Claude workspace whose Sealed Safety Data (encrypted prompts, responses and model reasoning) goes to storage the customer owns. Traffic still passes through automated misuse checks, a step with no human viewer. Human review by Anthropic is possible when a workspace stays on Anthropic-managed storage and has Anthropic Human Review switched on; a small, specialized team may then examine the automated findings. The beta offering that keeps Anthropic Human Review off at all times is Enterprise Frontier Safeguards (EFS).